**Two habits that preserve earlier reasoning**

Pin every conversation to the account where it began (on the Claude API, the organization), and never trim the history when handing turns to a different model. Both habits protect Claude Opus 5.6's thinking blocks. The API removes those blocks from requests aimed at other models, and from requests outside the producing account or a linked one, but a complete history lets Claude Opus 5.6 read them again on return. Claude Opus 5.5 is looser on both counts: its blocks have no account tie and several other models accept them.